Working with only a tiny number of cells from rare embryonic tissue, a developmental biologist opens his quality report and sees that many reads are copies of one another. He wonders whether the experiment is ruined and whether he must filter the data by hand.

The nextflow-development skill, included in the bio-research plugin in Anthropic's knowledge-work-plugins repository, answers this in its troubleshooting reference for nf-core ATAC-seq runs. It says high duplicates are normal for low-input samples, meaning samples with little starting material, which describes his. It also says the pipeline removes duplicates by default, so he does not need a separate cleanup step to take them out.

The one further action the reference suggests is to consider deeper sequencing. It gives no command-line flag for this entry, unlike its entry for runs that call few peaks.